A supplier may restate a bid, and the claude-for-manufacturing plugin keeps the versions distinct and linked. The restated bid receives a higher final number in its reference, and an optional field, `supersedes`, points to the reference it replaces. The middle part of the reference is the supplier: the vendor record ID, or `unlisted` along with the name in the supplier's own spelling. The supplier-bid contract calls this reference `bid_ref` and builds it from the sourcing event, the supplier and the counter:

```
<event_ref>/<supplier_id>/<n>
```